Add up every measured cost-adding prompt pattern except two, and the total is only about half of what those two cost together. That was the result on representative benchmark evals of Claude-powered apps. The pair was "verify twice" and "be maximally thorough", both of them action-triggering instructions. For anyone lowering a Claude prompt's cost, the practical consequence is to search for lines that cause redundant actions before shortening any text.